An operations lead who has never written code has an idea for automating a recurring process, and she wonders whether staff like her can do more than ask an AI questions.

Joel Hron, CTO of Thomson Reuters, addressed this in a Q&A with Anthropic. He said Claude Enterprise had already enabled strong adoption beyond engineering, with product, operations and business teams using it heavily. What Cowork adds, he said, is structured workflow capability: non-developers can move further into automation and light prototyping with the documents and data they already use every day. Cowork is Anthropic's product for letting Claude work on local files autonomously. His example was a product manager who describes a workflow, attaches relevant files and generates a first-draft structure or analysis for the broader team to review. Hron cautioned that Thomson Reuters was still in pilot mode, though early signals were strong.